**Q: Does the Data Engineering plugin start from zero every time I analyze the same warehouse, or does it keep anything it figured out?**

It keeps some of what it finds. The Data Engineering plugin from the Claude plugin marketplace caches two things: patterns it has discovered, and table-to-concept mappings, which link tables in your warehouse to the concepts they represent. According to its marketplace listing, this caching is why repeated analysis gets faster over time. That speed-up is the listing's own claim about the plugin, and it applies to analysis you repeat.